**Conversation at a whiteboard: speeding up a document summarizer on the Claude API**

*Priya:* Our summarizer streams its responses and uses prompt caching, so those are done. I want to try a smaller model next, or pay for fast mode.

*Tomas:* Have you confirmed that both features work? Code that sets up caching is not proof of caching. Look in the code or the logs. For prompt caching, cache reads above zero are one sign that it is taking effect. I wouldn't list other changes before that check.

*Priya:* Suppose both check out. Is the smaller model worth trying?

*Tomas:* Two questions come first for any idea like that: does it fit this code, and what can it break? A smaller model can change the summaries, and it can even finish later, which shows up only in measurement. Then ask where the time goes. If most of the wait is outside the model, in tool execution, queues or our own processing, swapping models can't reach it, and we need a lever that does.

*Priya:* And fast mode?

*Tomas:* It shortens the wait and it costs extra, so put the cost beside the gain. A task's time is roughly calls × time to first token, plus output tokens ÷ output speed, plus everything else. Fast mode works on the middle term. Producing fewer output tokens works on that same term and adds no cost.

*Priya:* So shorter outputs are the free option.

*Tomas:* They add no dollars, which is different from being safe. Shorter outputs can change the answers, so our eval has to show that quality held. The habit applies to every paid lever: look for the changes that add no cost and move the same term, so the paid one isn't the only answer on the table.